# Reference card: `stop_reason` and the Claude API client tool loop

Client tools are tools that your application executes. The `stop_reason` value in each Claude API response tells the application whether to keep looping.

**The cycle**

1. The first request carries the `tools` array and the user message.
2. A response with `stop_reason: "tool_use"` holds one or more `tool_use` blocks, each a request to run a tool.
3. Run the tool for every block and format each output as a `tool_result` block.
4. The next request contains the original messages, the assistant's response, and a user message with those `tool_result` blocks.
5. Return to step 2 for as long as `stop_reason == "tool_use"`.

**Continue or exit**

| `stop_reason` | Client tool loop |
|---|---|
| `"tool_use"` | continues |
| `"end_turn"` | exits |
| `"max_tokens"` | exits |
| `"stop_sequence"` | exits |
| `"refusal"` | exits |

The exit rows are examples, since any value other than `"tool_use"` ends the loop. Leaving the loop does not prove that the task succeeded. Claude has either produced a final answer or stopped for another reason, and the application should handle that second case.

**Variation for slow tools**

The cycle above has each tool's output in hand before step 4 is sent. Async tools are an optional alternative for a slow user-defined tool, meaning one whose schema and code you wrote. The application answers the call with a `tool_result` block before the tool finishes and sends the output later. Adopting async tools requires changing this `while` loop, so the five steps cannot be reused as written.